**Decision guide: what to switch on and what changes by default in Claude Code 2.1.283**

Some changes in Claude Code 2.1.283 take effect only when configured, and others alter a default. This guide sorts five of them by goal.

**To keep new model releases blocked until they are listed,** use the managed setting `availableModelsMatch` with the value `"exact"`. Each `availableModels` entry then permits only the version it names.

**To block particular models regardless of the allowed list,** use the managed setting `deniedModels`, which prevails even where `availableModels` permits the model.

**To see at an LLM gateway which requests belong to one user prompt,** opt in with `CLAUDE_CODE_GATEWAY_HINT_HEADERS=1`. The gateway hint headers now include `x-claude-code-prompt-id` for this grouping.

**To load test the Claude apps gateway,** opt in to the `load_test_mode` config block. Requests are built and signed, nothing is sent upstream, and clients receive a canned reply. For Amazon Bedrock's Mantle endpoint, the same gateway has a new `mantle` upstream provider.

**To choose the starting permission mode,** set `permissions.defaultMode`. With no permission mode configured, interactive sessions on third-party providers or with telemetry off start in auto mode.

**To resume an artifact watch that has ended,** publish or watch the artifact again, which re-arms it. A watch that was armed automatically now ends after 3.5 hours with no activity. This limit is for automatic watches, not for one the user asked for.